Stability was one of the conditions written into the pre-registered confirm, a set of fresh eval runs, for the winner of a measured Claude cost search on a frontier-hard eval. The winner failed it. During selection the configuration, one model tier at one effort level, scored 11 of 20. Its three confirm runs then returned 11, 6 and 11. Nothing about the configuration had changed between those runs, and the headline therefore had to carry the confirm's number rather than the selection score.